Three weeks ago a consumer protection clinic's supervising attorney took the short setup in Anthropic's legal-clinic plugin (claude-for-legal GitHub repository). Now she has time to go deeper, and she also wants to change one earlier answer without repeating everything.

The plugin's `cold-start-interview` skill gives her two commands, both named in the message that closes a quick start. To do the whole interview, which she can run at any time:

```
/legal-clinic:cold-start-interview --full
```

To redo a single part, with that part's name in place of `<section>`:

```
/legal-clinic:cold-start-interview --redo <section>
```

Both are useful because the quick path asks only about practice area, jurisdiction and supervision style, and marks the rest of the configuration `[DEFAULT]`. The quick choice isn't final, and the skill's orientation tells the attorney that everything can be changed later.